Arjun, a university lab manager, linked his drive to his Claude account and has used it in one-to-one messages with Claude. He is considering asking for the same files in the lab's group Slack channel, but first he wants to know whether he stays in charge and whether he can undo the link later.

He keeps that control. With personal connectors in Claude Tag (beta), Anthropic's product for adding Claude to a Slack channel, the user decides what Claude reaches and what the channel sees, the same as when using connectors in a direct message. A personal connector is a tool connected to the user's own Claude account, and nobody else in the channel can use it. Arjun can review a response before it posts, and he can disconnect a connector at any time. Anthropic announced the feature on September 24, 2026.